Claude Opus 5.5 has more room to save money on longer, harder tasks, Anthropic said, because those tasks give it more potential to avoid burning tokens on the wrong approach. Simple, short, and mechanical tasks will take the same number of turns regardless. Anthropic also ranked the two kinds of savings, writing that "A reduced turn is even more cost efficient than a cached token."